# Design note: one AWS federation setup for services in several languages

Our services call the Claude API from AWS through Workload Identity Federation, exchanging an STS-issued identity token for API access. The Python service is the reference that other teams port.

**Token retrieval stays in one small function.**

```python
import os

import anthropic
import boto3
from anthropic import WorkloadIdentityCredentials


def get_sts_web_identity_token() -> str:
    sts = boto3.client("sts", region_name="us-east-1")
    resp = sts.get_web_identity_token(
        Audience=["https://api.anthropic.com"],
        SigningAlgorithm="RS256",
        DurationSeconds=300,
    )
    return resp["WebIdentityToken"]


client = anthropic.Anthropic(
    credentials=WorkloadIdentityCredentials(
        identity_token_provider=get_sts_web_identity_token,
        federation_rule_id=os.environ["ANTHROPIC_FEDERATION_RULE_ID"],
        organization_id=os.environ["ANTHROPIC_ORGANIZATION_ID"],
        service_account_id=os.environ["ANTHROPIC_SERVICE_ACCOUNT_ID"],
        workspace_id=os.environ.get("ANTHROPIC_WORKSPACE_ID"),
    ),
)
```

`identity_token_provider` receives the function itself, with no parentheses after its name. The resulting client makes requests through `client.messages.create(...)`.

**Ports must use each SDK's own option name.** TypeScript calls it `identityTokenProvider`, and C# capitalizes it as `IdentityTokenProvider`. PHP uses the shorter `identityProvider`. In Go the option is `option.WithFederationTokenProvider()`, in Java it is `IdentityTokenConfig`, and in Rust it is `.identity_token()`.

**A direct exchange is our language-neutral test.** The four identifiers given to the Python credentials also appear as fields in a direct request to `https://api.anthropic.com/v1/oauth/token`, sent with `content-type: application/json`:

```json
{
  "grant_type": "urn:ietf:params:oauth:grant-type:jwt-bearer",
  "assertion": "<the STS-issued JWT>",
  "federation_rule_id": "fdrl_...",
  "organization_id": "00000000-0000-0000-0000-000000000000",
  "service_account_id": "svac_...",
  "workspace_id": "wrkspc_..."
}
```

Here `assertion` carries the token from STS, and `organization_id` is a UUID while the other three IDs have prefixes. Each team runs this exchange from inside its workload before wiring up its SDK.